Fields, lists and workflows each give their name to two tools in a Claude connection for church data. For fields, the pair is `people_field_data` and `people_field_definitions`; for lists, `people_list_results` and `people_lists`; and for workflows, `people_workflow_cards` and `people_workflow_categories`. These six identifiers are part of the 24 tools named by Planning Center in the Claude marketplace.